**I'm sketching a mod for Claude Code in a fullscreen terminal. Where on screen can I put things, and can I replace the prompt itself?**

The prompt stays Claude Code's own, so plan around it. In a terminal session with fullscreen rendering, a mod can add five things:

- a pane, shown as a sidebar on the right
- a toast at the top right of the transcript
- a log line inside the transcript
- a band above the prompt
- a status line under the prompt

A mod can also redraw three things that Claude Code already shows: messages, tool call rows and the spinner. The sidebar position depends on width. In a narrower terminal, the pane sits above the prompt instead of beside the transcript.